`CustomField` is the object type that the Common Room roi-attribution skill lists to locate CRM fields. It calls `list_objects` with the filter `entityType` eq `<cot_id>` (the object's type id) and properties `["id","name"]`, first for the Opportunity and then for the Account. On the Opportunity it seeks stage, amount, type or record type, created date and close date, and on the Account the domain/website field. Field ids are passed in `properties` as `cf_…` and return under `customFields.cf_…`. With no created-date field, "sourced" timing can't be checked, and Claude is to say so.